Before rolling a tool out to his team, a marketing operations manager wants to know which jobs one of its parts is meant to cover. The part is the `content-creation` skill in the marketing plugin of Anthropic's anthropics/knowledge-work-plugins repository, and the answer sits in its frontmatter, the block of settings at the top of the file:

```yaml
name: content-creation
description: Draft marketing content across channels — blog posts, social media, email newsletters, landing pages, press releases, and case studies. Use when writing any marketing content, when you need channel-specific formatting, SEO-optimized copy, headline options, or calls to action.
user-invocable: false
```

The description gives him the scope: any marketing writing, plus four specific needs, which are formatting for a particular channel, copy optimized for search engines, headline choices and calls to action. The last line sets `user-invocable` to `false`.